Lena's renewal data is scattered: a CRM export in her downloads, a usage report on her desktop, meeting notes somewhere else. She is a renewals specialist who wants Claude to look at all of it together and leave the result somewhere she can find it.

In Claude Cowork, a working folder does that. She drags the inputs for her renewal risk audit into one folder and points Cowork at it. Typical inputs are a CRM export of the renewal book, a product-usage CSV, and last quarter's QBR (quarterly business review) notes. Her folder `Renewals / FY26-Q3` might hold:

```
q3-renewal-book.csv
usage-90d-by-account.csv
exec-commitments-open.md
```

Cowork reads from the folder and writes two things back to it: the risk audit and the link to the artifact, the shareable published version of the audit.